# How the Claude apps gateway relays telemetry

The Claude apps gateway, configured by `gateway.yaml`, receives OpenTelemetry Protocol (OTLP) exports from Claude Code and relays them to collectors that an administrator lists under `telemetry.forward_to`. Every entry has a `url` and can add `headers` and a switch for each signal:

```yaml
telemetry:
  forward_to:
    - url: https://otel-collector.internal.example.com
      headers:
        Authorization: ${OTLP_TOKEN}
      metrics: true
      logs: false
      traces: false
```

The `url` stops short of the signal path. The gateway appends paths such as `/v1/metrics` itself. A destination can be any OpenTelemetry-compatible backend, and the gateway relays OTLP in both protobuf and JSON encodings.

Three signals exist, and each destination chooses among them independently of the others. An entry with no switches receives metrics only. Metrics are aggregate counters, among them token counts, cost, and session counts. Logs and traces are more sensitive, since they can contain full Bash commands, tool inputs, and file paths from a developer's machine. Turn those two on only where the destination's access controls and retention policy suit that data.

The Claude Code CLI ships with telemetry off. Once both `telemetry.forward_to` and `listen.public_url` are set, the gateway switches it on for connected clients by delivering six environment variables through `/managed/settings`:

- `CLAUDE_CODE_ENABLE_TELEMETRY=1`
- `OTEL_METRICS_EXPORTER`
- `OTEL_LOGS_EXPORTER`
- `OTEL_TRACES_EXPORTER`
- `OTEL_EXPORTER_OTLP_ENDPOINT=<public_url>`
- `OTEL_EXPORTER_OTLP_PROTOCOL=http/protobuf`

`OTEL_RESOURCE_ATTRIBUTES` joins the set when the administrator adds custom labels.